**My webhook handler never matches `session.status_idle`. Webhooks use the same names as the stream, right?**

*I copied the event type check from my streaming code straight into the webhook receiver.*

That's the mistake. In Claude Managed Agents (beta), webhook event types are a separate set from the event types on the session stream, and some of the names differ. You've hit one such case: the stream emits `session.status_idle`, while the webhook name is `session.status_idled`, with a trailing "d". Change the webhook handler to match `session.status_idled` and leave the stream code as it is. Check any other type strings that you copied against the webhook event types as well.